**Q: I searched my Claude API agent transcripts for the marker our reasoning instruction asks for, and every single transcript has hits. That proves the instruction is being followed, right?**

Not yet. If your transcripts include the prompt, the prompt itself can contain that marker, since it has to describe what it's asking for. Those hits are static text, and left in the total they pass for model engagement.

Count how many times the marker occurs in the prompt and subtract that from each transcript's count. Suppose the prompt mentions the marker twice and a transcript contains it twice: the corrected count is zero, and the model produced none. Apply the same correction to every marker you count, whether it tracks plan-file writes, reasoning blocks or narration phrases.